**Q: `auth.claude.com` accepts our client assertions just fine. So what's missing before our Linked billing back end can call the Claude API as its operator?**

A federation rule for the service account. Client authentication in Linked billing (beta) has one job: the client assertion, a short-lived JWT from your identity provider, proves to Anthropic's authorization server at `auth.claude.com` that a request comes from your app. It gives no access to the Claude API. The operator service account, the non-human account that bills your linked customers, authenticates with a federation rule of its own, configured separately. Create the service account and its rule, then select it under **Operator service account** on the app's **Client authentication** tab.